Planning a security check of plugins at a sister company, a developer at a pet food maker assumes that a credential from the person at the very top will see both businesses. Each business is a linked organization under one Claude Enterprise parent organization, and the primary owner makes the key in the pet food organization.

The check would cover the wrong company. `read:org_audit` is the read-only audit scope for an Enterprise Admin API key, and only the primary owner can create a key holding it. That rule settles who creates the key, not how far it goes. A new key with `read:org_audit` reaches only the organization it is created in, and the other linked organizations stay outside.

To audit the sister company with this scope, the developer asks the primary owner to create the key in the sister company's organization.